A tenant may have a Conditional Access policy that blocks the device-code authentication flow, which is the default Entra ID sign-in flow for Claude Desktop on 3P (third-party) with Microsoft Foundry. Another flow falls outside such a policy, and it also finishes sign-in while **Allow public client flows** remains off on the app registration. That alternative is the browser flow, chosen by giving `inferenceFoundryAuthFlow` the value `browser`.